Priya's company buys its model access through Google Cloud, and she has been asked to get Claude Code running on a new laptop. Her draft plan is a long note to herself covering how to sign in to Google Cloud, which project to use, which region to choose, and which model to lock in.

Claude Code 2.1.98, released April 9, 2026, added an interactive Google Vertex AI setup wizard that covers those steps. She opens it from the Claude Code login screen by selecting "3rd-party platform". The wizard then guides her through GCP (Google Cloud Platform) authentication, project and region configuration, credential verification and model pinning. Because credential verification is one of the steps, her credentials are checked as part of setup. Running `claude --version` shows whether her installed version is 2.1.98 or later.